A weekly report for a screenwriting collaborator lists "reasoning errors per request", and the number looks worst for writers with the longest sessions. The team plans one large patch covering every suspected cause.

Both habits mislead under preserved thinking on the Claude API, where a replayed `thinking` block fails if the conversation before it changed. A stale block re-fails on every later request, so an entries-per-request figure only goes up with conversation length. The report should instead give the conversations that have a first break and the turn at which it happened.

The patch should be split too. Two causes fixed in one diff cannot be attributed or reverted separately. The team ships one cause per diff, for example first stopping the relocation of a `role: "system"` message, and re-measures after each one.